Dana works in information security and was tired of hearing about new developer tools a week before launch. When engineering mentioned Claude Code, she wanted evidence that involving her group from the start would help the rollout.

Anthropic provided an observation on this point in its May 14, 2026 article on Claude Code in large codebases. It reported that it had observed the smoothest deployments at organizations that establish cross-functional working groups early. A cross-functional working group here brings together representatives from engineering, information security and governance.

The group has two jobs in Anthropic's description: to define requirements together and to build a rollout roadmap. Dana can propose forming such a group early, with a seat for each of the three functions. The claim rests on deployments that Anthropic observed, so she should present it as Anthropic's observation.